**Code review: a team's Claude Code configuration**

The change under review targets Claude Code 2.1.319 (November 6, 2026) and a Claude apps gateway. Its description also proposes turning telemetry off to stop feature-flag fetching, and says that unattended subagents sometimes sit at permission prompts.

```
# Gateway: our collector reads the log level from a field
CLAUDE_GATEWAY_LOG_FORMAT=json

# Developers: wait for MCP results inside the tool call
CLAUDE_CODE_DISABLE_MCP_TASKS=1
```

**First line: approved.** Version 2.1.319 added this option, which turns the gateway's operational log lines into JSON carrying `severity`, `time` and `message`.

**Second line: wrong variable.** `CLAUDE_CODE_DISABLE_MCP_TASKS=1` turns MCP tasks off. Version 2.1.319 added terminal support in which a tool call that an MCP server runs as a task goes to the background immediately, and Claude is told the result on completion. The comment asks for waiting, which is the job of `CLAUDE_CODE_DISABLE_MCP_TASK_BACKGROUND`.

**Telemetry: a narrower option exists.** The release added `CLAUDE_CODE_DISABLE_FEATURE_FLAGS`, which stops feature-flag fetching and leaves telemetry on. Each flag then takes its built-in default. Check auto mode before merging, because 2.1.319 changed it for setups with telemetry or feature flags off: calls the server can't check are asked about or denied, with no fallback to the built-in classifier. Setting `CLAUDE_CODE_AUTO_MODE_SERVER=0` keeps the classifier, and Bedrock, Vertex and Foundry were unchanged.

**Stalled subagents: consider a setting.** With `permissions.denyInsteadOfPrompting`, also added in 2.1.319, a call that would wait for permission is denied and the turn moves on. It applies to terminal sessions, subagents and teammates.